A release engineer, Dmitri, has a nightly job that calls Claude Code non-interactively with `claude -p`. He tried to have that call install an add-on by sending the slash command he uses in normal sessions, and the log came back with `/plugin isn't available in this environment.`

That reply is expected. In `claude -p` runs, the `/plugin` command doesn't run. Plugins themselves still work there, because any plugin that is already installed does load.

Dmitri's fix is to move installation out of the prompt and into the shell, where the `claude plugin` commands install and manage plugins. His job runs the install as a separate step before the `claude -p` call:

```bash
claude plugin install formatter@your-org
claude plugin list
```

The second command prints the installed plugins with `Version`, `Scope`, and `Status` lines, so he can confirm what is there.